**Q: Experienced dev, new to Claude's reasoning output. What kinds of blocks should my response handler expect besides text?**

A Messages API response can include two reasoning-related kinds: thinking blocks and redacted thinking blocks. Working with them involves summaries and signatures. They can be streamed, and they can be sent back to Claude in later requests.

By default, the response leaves out the thinking text. Setting `display` to `"summarized"` fills each thinking block with a readable summary at the same cost. In the Python SDK:

```python
client = anthropic.Anthropic()

response = client.messages.create(
    model="claude-opus-5-6",
    max_tokens=16000,
    thinking={"type": "adaptive", "display": "summarized"},
    messages=[{"role": "user", "content": "Is 391 prime?"}],
)

for block in response.content:
    if block.type == "thinking":
        print(block.thinking)
```

To continue the conversation, add the whole response to `messages` with the blocks unchanged, including empty ones.